Extra AWS CloudTrail charges and explicit configuration are the price of logging some Claude Platform on AWS operations: inference, batches, files, skills, models, user profiles, usage and cost reports, and Claude Managed Agents operations apart from vaults and webhooks. CloudTrail classifies these as Data events. Operations on workspaces, external keys, telemetry destinations, compliance, vaults, webhooks, and rate limit increase requests are recorded by default, because they are Management events.